**Approving work in a single sentence**

Pre-approving an action for Claude Tag in Slack takes ordinary language. An admin writes a single sentence stating the approved work, for instance that deploying to the staging cluster from a session in this channel is a normal workflow. Since nobody confirms such actions as they happen, the sentence should identify which tool, which action and which environment it permits. Anything that opens a sensitive system goes on the smallest scope requiring it, such as one channel. That sentence is an auto mode allow rule.